# Troubleshooting: can't sign in to the self-hosted Claude Managed Agents console

These entries concern the console, the webpage that a self-hosted Claude Managed Agents server serves at the same address as its API. The examples assume the server's address is `https://cma.example.com`.

**The console says that logging in isn't set up on this server.** Sign-in has not been configured. An administrator needs to set it up.

**Sign-in fails at an `http://` address.** On plain HTTP, the only addresses where sign-in works are `localhost` and `127.0.0.1`. For any other address, the console has to be served over HTTPS, with a proxy in front of port 8400 that terminates TLS.

**Single sign-on is configured, but console sign-in still fails.** Two settings are worth comparing with what the console requires. Both involve the identity provider application that was registered for the terminal login, because the console signs people in through it.

- *Order of `audiences`.* Each token is checked against the first entry of `audiences` in the issuer entry. If the terminal-login application's audience sits second or later, move it to the first position.
- *Redirect URI and origin.* The application needs the server's HTTPS address as a second redirect URI, written with the trailing slash: `https://cma.example.com/`. The origin `https://cma.example.com`, which has no trailing slash, must also be allowed for cross-origin (CORS) requests.